Yuki has just finished reading a review of her e-commerce app's numbers. It flagged a weak checkout rate, and she does not want to rebuild the whole exercise from scratch next month.

The final step of the metrics-review skill deals with what comes next. The skill is part of the Product Management plugin in Anthropic's anthropics/knowledge-work-plugins repository. After generating the review, it tells Claude to ask whether any metric needs deeper investigation and to make three offers:

- to create a dashboard spec for ongoing monitoring
- to draft experiment proposals for areas of concern
- to set up a metrics review template for recurring use

These are offers for the user to take up. Yuki might ask for a deeper look at checkout, accept the experiment proposals for that weak spot, and take the template for her monthly review.